The Anthropic Terraform provider is installed by the `terraform init` command. For any configuration that uses `source = "anthropics/anthropic"`, that command installs the provider from the Terraform Registry. The address goes in the `required_providers` block of the configuration, as in the provider's README:

```hcl
terraform {
  required_providers {
    anthropic = {
      source  = "anthropics/anthropic"
      version = "~> 0.5.1"
    }
  }
}
```